**Reference table: interrupting and archiving threads by state (Claude Managed Agents)**

In a Managed Agents multiagent session (beta), each agent has a thread, and the effect of `user.interrupt` or an archive request depends on the thread's state. The status `requires_action` means that the thread is blocked on a pending tool call that the client must answer.

| Thread state | `user.interrupt` naming the thread | Archiving |
|---|---|---|
| Running | Interrupts the thread | Interrupt it first |
| Child blocked on `requires_action` | Closes pending calls with errors, then `end_turn` | Allowed directly |
| Idle with `end_turn` | No-op | Allowed |
| Idle with `budget_reached` | No-op | Allowed |
| Terminated | 400 error | Not covered here |
| Thread of an open workflow run | Separate dynamic-workflow rules | Not possible while the run is open |

**The `requires_action` row.** Every pending tool call receives an error tool result reading `"Tool execution was interrupted before completion. Please retry."` The server then re-emits `session.thread_status_idle` carrying `stop_reason: end_turn` straight away, with no model sampling in between. For archiving, this state already counts as idle, so the interrupt can be skipped.

**The archive column.** The rule is that a thread must be idle, which leaves running threads as the only ones needing a prior interrupt.

**An exception to the no-op rule.** On a self-hosted environment, a worker can fail the work item it claimed, with a memory-store mount error being one cause. The session then shows `idle`, yet an interrupt has an effect: it re-queues the failed work, which is retried when a worker next claims it.